**Q: Our classifier in Claude Approvals added a reviewer who can't approve, and the check is waiting on them. How do I get them off the pull request?**

Fix the prompt first, then rerun. This situation comes up in Claude Approvals (public beta, Team and Enterprise plans) when a custom classifier has `reviewers` in its `tools` list and its prompt names someone who can't approve.

1. Change the classifier's prompt, either `prompt` in `def.yml` or `prompt.md`, so that it stops adding that person, and merge the change.
2. Allow five minutes.
3. Comment on the affected pull request:

```
@claude approvals rerun
```

The merge has to come first because Approvals runs the default branch's copy of the prompt. When you edit the list of logins, name people who have write access.